**We were told we'd need Premium seats on our Claude Team plan for anyone who wants Claude Code. Is that right?**

No, Claude Code access comes with both seat types. A Team plan has two of them. A Standard seat gives a member the base features, usage limits and access to Claude Code. A Premium seat contains all of that and adds higher usage limits. What separates the two is capacity, so a developer who only needs to be able to use Claude Code can do so from a Standard seat. Premium is the one to consider for someone who needs more usage than Standard allows.